The developer of a meeting-notes product designed storage for two credentials per linked customer, one for immediate use and one for renewal. In testing, only the first arrives, and the second column stays empty.

In Claude Platform OAuth (beta), a connection is the record of a link to an app, with an ID starting with `ocon_`. The phrase "a connection's OAuth tokens" covers two things. One is the access token that `auth.claude.com` returns for the connection. The other is the refresh token, which `auth.claude.com` returns with `offline_access`.

So the first thing to check is whether the authorization included `offline_access`. The token endpoint is `https://auth.claude.com/v1/oauth/token`, and each `POST` to it needs client authentication in the body. One detail applies once renewals work: a refresh of a billing connection must leave out the `scope` parameter, because sending it returns `invalid_scope`.